**Q: Claude just finished its reply. Can my next entry in `messages` be a system message, with no user turn in between?**

Usually not. In the Claude API, a mid-conversation `role: "system"` message can follow an `assistant` message only when that assistant message ends in server-tool use. After an ordinary assistant reply, a user message has to come first, and the system message goes after that.

A second rule governs what comes next: the system message must be the final entry in `messages`, or the entry after it must be an `assistant` turn. An order of user, system, assistant is valid, while user, system, user is not. It also cannot be `messages[0]`. All of this applies only to models that support mid-conversation system messages; other models return a 400.